`search_actions` is the discovery half of the search + execute pattern in the `build-mcp-server` skill. This read-only MCP tool accepts a plain-English `intent` and returns the top 10 matching actions from the catalog, with IDs, descriptions and parameter schemas. Its description tells the model to call it first. The `rankActions` function can begin as keyword matching and move to embeddings if precision matters.

```typescript
server.registerTool(
  "search_actions",
  {
    description: "Find available actions matching an intent. Call this first to discover what's possible. Returns action IDs, descriptions, and parameter schemas.",
    inputSchema: { intent: z.string().describe("What you want to do, in plain English") },
    annotations: { readOnlyHint: true },
  },
  async ({ intent }) => {
    const matches = rankActions(CATALOG, intent).slice(0, 10);
    return { content: [{ type: "text", text: JSON.stringify(matches, null, 2) }] };
  },
);
```